`--web isn't available with` and `--web is off here` are the messages that Claude Code prints when `claude mcp add --web` runs without feature-flag fetching, which the `--web` option needs. The command, which adds a remote Model Context Protocol (MCP) server to claude.ai as a connector, stops at either message. If you switched fetching off yourself, switch it back on. In other cases, such as a third-party provider or a Claude apps gateway, put the server in your Claude Code configuration with `claude mcp add --transport http`.